No automatic renewal check, self-chosen expiry dates and self-managed upkeep go together on certain Claude Enterprise MCP tunnel installs. On these, the administrator renews the server certificate ahead of its date and also replaces the certificate authority (CA) behind that certificate ahead of the CA's date. Anyone who installed with `kubectl apply` is in this group without exception, because such installs run on the option named your own server certificate.